**Checking a Claude plugin's files before pushing**

A Claude plugin is laid out as a folder with a manifest and files for its components, and a developer should have those files checked before pushing them. Claude Code, the command-line coding tool from Anthropic, supplies a command for this job. To check both the manifest and the component files, run the following from your terminal:

```
claude plugin validate
```